**As far as I can tell, the concepts folder in the zoom-meeting-sdk-windows skill has more than the architecture pattern, including something on how Custom UI draws video. Correct?**

Correct. The `concepts/` folder of this skill, part of the partner-built Zoom plugin in anthropics/knowledge-work-plugins, has three more documents alongside `sdk-architecture-pattern.md`. The file `singleton-hierarchy.md` is a navigation guide to Zoom Windows Meeting SDK services, which form a service tree four levels deep. Custom UI rendering is explained in `custom-ui-architecture.md`, covering child HWNDs, D3D, layout and events. Finally, `custom-ui-vs-raw-data.md` is a decision guide for choosing between an SDK-rendered and a self-rendered Custom UI approach.